**Claude Opus 5: which effort values exist, and where do I begin?**

All five are supported: `low`, `medium`, `high`, `xhigh` and `max`. Effort sets how many tokens the model spends, and you pass it as `output_config.effort` in the Messages API.

Begin at `high`, the default on Claude Opus 5, and let your evals move you from there. Demanding coding and agentic work is the case for `xhigh`. Choose `max` when a task justifies unconstrained token spending.

Going down matters as much as going up. `low` and `medium` are your primary control over token cost and response time, so use them liberally wherever evals show that quality holds. Effort values inherited from an earlier model shouldn't be reused on Claude Opus 5. Run a fresh effort sweep, meaning a test of the levels on your own evals.